`detect.py` chooses the serial port in the m5-onboard workflow (cwc-makers plugin) when `--port` is omitted. It picks the most likely candidate: a native-USB ESP32-S3, which appears as `/dev/cu.usbmodem*` on macOS, `/dev/ttyACM*` on Linux and `COMx` on Windows, or a CH9102/CP210x UART bridge on older boards. Bluetooth-serial ports are filtered out, and the script asks if several candidates are present. The skill gives Claude a matching rule: when multiple devices are plugged in, ask which port to target and do not guess.